**Q: Claude Desktop on third-party (3P), `otlpProtocol` is `grpc`, endpoint on port 4317. Code session data arrives; app events and Windows chats don't. Why?**

Some streams export over HTTP even when you choose `grpc`. The app's own `claude-desktop` stream always uses `http/json`, and Claude tab sessions use `http/protobuf` on Windows, or on other platforms when the Claude Code engine has an HTTP proxy. These substitutions change the protocol only, not the endpoint. If `otlpEndpoint` is your collector's OTLP/gRPC receiver (conventionally port 4317), a stream that exports over HTTP never reaches the collector.

Point the export at the OTLP/HTTP receiver instead:

```json
{
  "otlpProtocol": "http/protobuf",
  "otlpEndpoint": "https://otel-collector.example.com:4318"
}
```